**Office hours: "Do I really need an eval?"**

A developer who maintains a recipe-suggestion app built on the Claude API brought a question to a senior colleague.

*Developer:* I want to move the app to a newer Claude model. I tried five prompts by hand and the answers read well. Is that enough?

*Colleague:* It tells you about five prompts. A model migration is one of the typical moments for an eval, along with rewriting a prompt or adding a tool. In each case you're about to change something and you need to know whether the change helped. The `claude-api` skill has a command for building one, `/claude-api build-eval`.

*Developer:* What counts as an eval here?

*Colleague:* Three things together. You need a set of input examples, some way to run your app against each input, and some way to grade each output that comes back. Your five prompts are the start of the first part, and you have neither of the others yet.

*Developer:* So the command writes up a testing strategy for me?

*Colleague:* No. Its goal is a runnable eval that you trust, good enough that you could use it to make deploy decisions. A document about evals isn't the deliverable.

*Developer:* How will I know it's trustworthy?

*Colleague:* By two reactions of your own. When you read the inputs, you should be able to say "yes, those are the cases I care about." When you read the grades, you should be able to say "yes, that's measuring the right thing." Those two matter much more than the exact shape the eval takes.